**We're moving a Claude integration to a different platform next quarter. It relies on automatic prompt caching today. Anything to check first?**

Confirm that the target platform and the model you'll run there offer automatic caching, since availability varies by both. Automatic caching is the `cache_control` field at the top level of the request. Where the feature is missing, that field is rejected, so the request does not simply proceed without caching.

In that environment, use explicit block-level markers only. For a multi-turn conversation, mark the last content block of the most recently appended turn on each request:

```json
messages[-1].content[-1].cache_control = {"type": "ephemeral"}
```

For a large shared system prompt, mark the last system text block, which caches the tools and the system prompt together.